A pinned conformance release version is what SEP-1730 SDK tier assessments run against under SEP-2484, a Model Context Protocol (MCP) proposal created 2026-03-27; they do not use the tip of the conformance repository. Checks added to a SEP's scenario after it is `Final`, whether extra edge cases or coverage of previously excluded requirements, land on the main branch. They affect tier percentages only when the next tiering assessment adopts a newer conformance release, so SDK maintainers have a stable target between tiering waves.